A finance systems analyst has one afternoon to judge whether a code guide deserves a place on her team's reading list. She wants to know what it emphasizes, whether it goes beyond toy demos, and whether it teaches building something of one's own.

The Claude Skills Cookbook, found in the `skills/` folder of Anthropic's anthropics/claude-cookbooks repository, states its key features up front. One is progressive disclosure, meaning that Skills (packages of instructions, code and resources for Claude) load only when needed. The others speak to her questions directly. The cookbook has a financial focus, with real-world examples for finance and business analytics. It covers custom skills development, teaching readers to build and deploy their own skills. It also describes its examples as production-ready, meaning code meant to be adapted for immediate use.